Looking for the code that draws the charts in a generated incident report, a data analyst searches a workshop repository for a PDF template. He wants to know where the document's layout comes from.

In Anthropic's "Ship Your First Managed Agent" workshop (anthropics/cwc-workshops), the `postmortem-report` skill only says what a postmortem must contain. A skill in Claude Managed Agents is a folder of instructions the agent loads on demand. The agent, which runs on `claude-opus-5-5` unless its model is changed in `.env`, writes its own code and runs it in the sandbox, its cloud container, to build the PDF. It computes the charts from the log.

To see this happen, he completes Part 4 with the Claude Code prompt `let it write a postmortem PDF` and then asks the agent, "Write the postmortem PDF."